**systemd gave up on my runner despite `Restart=always`**

*Doesn't "always" mean always? My Claude Code self-hosted runner exited several times in a row and now systemd isn't bringing it back.*

`Restart=always` is still subject to the unit's start rate limit, which is five starts in 10 seconds by default. Once the unit reaches that limit, systemd stops restarting it.

You can start it again once the rate limit's interval has passed, or after you run:

```bash
systemctl reset-failed
```

A runner that exits right after starting several times in a row may have a failed start, so first read its output for a `[runner:fatal]` or `error:` line and fix the cause. Claude Code self-hosted environments, which run cloud sessions on runners in your network, are in public beta on Team and Enterprise plans.